**An error handler that mislabels conflicts as malformed requests**

A handler that switches on `error.type` alone will file some valid Claude Compliance API calls under "bad request". A project delete blocked by attached chats, for example, has correct syntax and sufficient authorization, yet its body says `invalid_request_error` exactly as a 400 body does. What stands in the way is the present state of the resource. The reliable marker for that situation is the HTTP status code, 409 Conflict.